Some teams running self-hosted sandboxes for Claude Managed Agents (beta) want no idle process polling the work queue between sessions. They can let Anthropic notify them when a session run begins and launch the worker only then. The cost of this approach is an endpoint that Anthropic can reach. Setup happens in the Claude Console, where you register a webhook endpoint, and the handler behind it is written with the Python, TypeScript or Go SDK. The event that endpoint subscribes to, and that starts the worker, is `session.status_run_started`.